One hundred requests per minute is the allowance that an organization's Admin API requests share. A pipeline that reads or writes the Claude Desktop configuration at `https://api.anthropic.com/v1/organizations/desktop_config` counts toward that per-organization total together with other Admin API traffic. The pipeline can therefore reach the limit even when it sends fewer than 100 requests itself. Going over the limit produces a `429` response.